**Briefing: the Code with Claude build session for Claude Managed Agents**

Code with Claude has a session page on claude.com for a workshop-style session in which attendees build an agent themselves. The page is at https://claude.com/code-with-claude/session/tyo-build-production-ready-agent, and it opens with this description: "A hands-on build session for Claude Managed Agents."

*Product.* Claude Managed Agents is the subject of the session, and it is what participants build with.

*Format.* The session is hands-on, so the people attending do the deployment work themselves.

*Starting point.* Participants begin from scratch, without an existing agent to modify.

*Result.* The session description calls the agent that participants deploy "production-ready".

*Follow-up work.* Deployment is not the last activity. Once the agent has been deployed, attendees debug it and monitor it, and they do both live.

*Tool.* The developer console is where the debugging and monitoring take place.

Addressing attendees directly, the description puts the whole plan in one sentence: "You'll deploy a production-ready agent from scratch, then debug and monitor it live in the developer console."